**I have an API key set and also an Anthropic profile. How can I tell which one Claude Code is actually using?**

Read the warning that Claude Code shows when both are set. Version 2.1.327, dated November 17, 2026, improved that warning in two ways: it says which of the two, the API key or the Anthropic profile, is in use, and it explains how to switch to the profile. If the key turns out to be active and you wanted the profile, follow the steps in the message. The warning concerns the case where both are configured together. Should yours lack these details, check your installed version with `claude --version`.